Before building anything, a developer at a translation agency proposes a pipeline for job estimates. First, Claude Sonnet 5.5 would reason freely about word counts, language pairs and rush rules. A second request would then turn that answer into JSON.

This split has been tested on Claude Sonnet 5.5. One request for the answer and another for the JSON led to high answer accuracy and high JSON compliance, but at very high cost and latency.

A single request is the place to start. Structured outputs, where available, make the response text JSON that matches a schema. Combined with adaptive thinking, accuracy stays high with either `xhigh` effort or `high` effort plus this closing line in the system prompt:

```text
Think the problem through before you answer.
```

At `high`, that line brings accuracy close to `xhigh` for a modest increase in output tokens.